**What gotchas should I expect when narrowing Claude Enterprise Analytics API user activity to a single project?**

There are three. First, the project filter takes classic project IDs only. An ID starting with `chan_`, which belongs to the new projects experience, returns a 400 error.

Second, each day's project activity is counted in exactly one place. If the user sent a chat message that day in Chat and Cowork unified (Cowork's features inside claude.ai chat), all their project activity goes to `chat_cowork_unified_metrics.chat`. On other days it goes to `chat_metrics`, so read both objects across a date range.

Third, `distinct_skills_used_count` in `chat_metrics` is `null` when this filter is on. That `null` means the value is not available, which differs from a count of zero.